Hugo manages a small catering business and repeats the same routine with Claude every week: he pastes in his steps for drafting supplier orders and his preferred format for event quotes. A friend told him to package it all as a plugin, but the explanation involved JSON manifests and folders of Markdown files, and Hugo has no interest in editing those. He only wants it for himself.

The fitting route is "Create a plugin with Claude," which makes a Claude plugin from a conversation. It is meant for someone who wants a plugin for their own use without writing files.

A plugin is a folder that packages skills, MCP connectors, commands, and agents so they are added together. Building one by hand means writing a manifest at `.claude-plugin/plugin.json` and the component files. With this option, Hugo skips that work and gets the plugin from a conversation.